Gustavo supports data scientists who run Linux tools through WSL on Windows laptops. He plans to drop the company's Claude Code rules into the Linux system folder and treat them as out of the users' reach.

On WSL, that folder doesn't give him such protection. Claude Code reads file-based managed settings, the organization's deployed policy, from `/etc/claude-code/` on Linux and WSL. On WSL, `/etc/claude-code` is user-writable, just as the Windows HKCU registry is, so the person the policy governs can write to it.

The setting Gustavo should look at is `wslInheritsWindowsSettings`, one of the two control keys in Claude Code managed settings, alongside `managedSourcesBehavior`. It bears on when the Windows managed documents rank above the WSL directory. The HKLM registry or the Windows managed settings file, `C:\Program Files\ClaudeCode\managed-settings.json`, can turn it on.